**Idle cleanup during a rollback of self-hosted Claude Managed Agents**

Self-hosted Claude Managed Agents has a housekeeping feature called idle cleanup. After a session has been idle for a set time, idle cleanup deletes that session's `/workspace` files. It becomes a hazard when you roll back an upgrade, which means returning from the new release to the old release that you ran before. In two situations it can delete files that you still need: when the deployment runs release 0.17.x or earlier, and after any restore of a database backup.

A rollback takes one of two forms. You redeploy the old release on the migrated database, or you restore your backup. Idle cleanup must be off for both, even when you plan only a redeploy, because a redeploy can end in a restore. The change belongs in the files of the old release and of the new release, so that cleanup stays off whichever one starts.

The setting depends on how you deploy.

On Kubernetes, the limit is `dispatcher.retentionDays` in the sandbox values files. Write down any value that the new files hold. Then change it to `0` in every file, old or new, that sets it.

On Docker Compose, the limit is `CMA_SANDBOX_WORKSPACE_KEEP` in `.env`. Write down any value in the new `.env`, then put this line in both `.env` files:

```
CMA_SANDBOX_WORKSPACE_KEEP=0
```

A missing line doesn't mean that cleanup is off. The default limit is 7 days, so add the line where it's absent. Setting it on a release that has no idle cleanup is safe.

The values that you wrote down are the ones that you put back when you turn cleanup on again later.